**Process-wide scope of the user profile custom header**

The `anthropic-user-profile-id` custom header, once added to Claude Code or the Claude Agent SDK, covers every request the process makes. Its value is the `uprof_` ID of a user profile, the record that represents one end customer. A process therefore carries exactly one customer's ID, and each further customer needs a process of its own. Authenticate that process with a credential from the organization that created the user profile; a claude.ai login is not the credential to use. On Amazon Bedrock, contact your account team instead.